**Where group-provisioned skills appear**

Group-provisioned skills on a Claude Enterprise plan are skills bundled into a plugin and assigned to a group. They appear in three places: chat (on the web and in the "Chat" tab of Claude Desktop), Claude Cowork, and Claude Code in the terminal for users who sign in with their Claude account. Group targeting that was already configured for Cowork carries over to chat with no extra steps.